An inside sales coordinator has just received a customer's request for pricing and doesn't remember which tool in the Claude for Manufacturing plugin handles it. He doesn't need to. The plugin, published in Anthropic's anthropics/claude-plugins-official repository, is built so that a person describes a need and the right skill picks it up.

For an incoming RFQ, meaning a customer's request for a quote, that skill is customer-inquiry-intake. Its description says to use it when someone says things like:

- "an RFQ came in"
- "can we quote this"
- "should we bid this job"
- "read this inquiry"
- "what's missing from this RFQ?"

These phrases match what the skill produces: an intake form of specifications, quantities and dates, a report of what is missing or ambiguous, questions drafted for the customer, and a provisional bid or no-bid recommendation.